**Q: I thought `budget_tokens` was the standard way to control thinking. What do I use on Claude Fable 5.2 when porting from Claude Opus 4.6?**

Use an effort level. Manual extended thinking, written as `thinking: {type: "enabled", budget_tokens: N}`, returns a 400 error on Claude Fable 5.2, where adaptive thinking is always on and the effort parameter controls how deeply the model thinks. All five effort levels are supported, and the default is `high`. Messages API requests written for Claude Opus 4.6 or earlier should lose these before the move:

- `temperature`
- `top_p`
- `top_k`
- `thinking: {type: "enabled", budget_tokens: N}`